**Surely Claude has to read a big tool response before it can throw most of it away?**

*My database tool returns whole tables, and I've assumed the token cost is unavoidable.*

That assumption holds for standard tool use, where each result enters Claude's context. Programmatic tool calling in the Claude API works differently. Claude writes a script that runs in the code execution container, and when the script invokes your database tool, the table returns to the running code. The script can then filter the rows with normal control flow inside the container, before anything reaches the context window. Only the script's final output goes back to Claude.

Large intermediate results that should be filtered first are one of two situations the feature suits; the other is chaining many tool calls.